Looking up the ID behind an environment name is a step on the way to a first session on self-hosted Claude Managed Agents. Search for `compose-sandbox` if the server came from the quickstart stack, or for `default` if it came from the Helm charts. Teams with their own workers already have the ID in the admin CLI's output. Store it in the shell, substituting yours for this example:

```bash
export ENVIRONMENT_ID=env_01595EKxaaTTGwwY3kyXdtbs
```

The command that reports names and IDs for all environments is `ant beta:environments list`.